**Our voice app reads Claude Opus 5's replies aloud, and they run long. My plan is `effort: low` so it says less. Good idea?**

That plan won't dependably work. On Claude Opus 5, effort governs the volume of thinking, not the length of the visible response, so changing it doesn't reliably shorten replies. Ask for the length in your prompt:

```python
client = anthropic.Anthropic()

response = client.messages.create(
    model="claude-opus-5",
    max_tokens=4096,
    messages=[
        {
            "role": "user",
            "content": "In two short sentences, explain why bread rises.",
        }
    ],
    output_config={"effort": "low"},
)
```

In this Python SDK call, the words "In two short sentences" set the length. The `low` effort value serves a different goal, which is lower token cost and faster responses where your evals show that quality holds.